**I bumped `version` in the marketplace entry and it was ignored**

*The marketplace entry overrides the plugin manifest for metadata in Claude Code. I've seen it happen with `displayName`. So why does my entry's `"version": "2.0.0"` lose to the `"1.2.0"` in `plugin.json`?*

The entry doesn't override all metadata, and `version` runs the other way. When both the plugin's `.claude-plugin/plugin.json` manifest and its marketplace entry declare a `version`, Claude Code uses the manifest's, so yours resolves to `1.2.0`. What you saw with `displayName` is real: for display fields and for `defaultEnabled`, the entry is the one that prevails.

The entry's `strict` field, which governs whether the entry may add components, doesn't affect this. Raise the number in the manifest instead:

```json
{
  "name": "deploy-tools",
  "version": "2.0.0"
}
```